**Can someone paste a curl command for removing a service account from a workspace? I've got my Admin API key ready for the `$ANTHROPIC_API_KEY` variable.**

Here is the command for the Claude API's Delete Service Account Workspace Member endpoint, but your Admin API key won't work in it:

```bash
curl https://api.anthropic.com/v1/organizations/workspaces/$WORKSPACE_ID/service_accounts/$SERVICE_ACCOUNT_ID \
    -X DELETE \
    -H 'anthropic-version: 2026-10-21' \
    -H "Authorization: Bearer $ANTHROPIC_API_KEY"
```

Despite the variable's name, the bearer value must be an OAuth access token with the `org:admin` scope, because this endpoint doesn't accept Admin API keys. Get the token from `ant auth login --scope org:admin` or a workload identity federation rule. Then set `$WORKSPACE_ID` and `$SERVICE_ACCOUNT_ID` to the IDs of the workspace and the service account. An archived workspace returns 400.